**I've got an Admin API key for our org. Shouldn't that be enough to add a service account to a workspace?**

No. The Claude API's beta endpoint for this job, `POST /v1/organizations/workspaces/{workspace_id}/service_accounts`, does not take Admin API keys. It wants an OAuth access token with the `org:admin` scope, and there are two ways to get one.

The first is to log in with the `ant` command and request that scope:

```bash
ant auth login --scope org:admin
```

The second is a workload identity federation (WIF) rule that yields a token with the `org:admin` scope. Whichever route you take, send the resulting token as the bearer value in the request's `Authorization` header in place of the key.